**Keeping a writer subagent on vetted findings in a Claude Managed Agents team**

In a team where a researcher gathers material and a coordinator forwards it to a writer, the writer should work only from what it is handed. If it could search on its own, new unvetted results could replace the researcher's findings. Claude Managed Agents (beta) prevents that when the writer is created with its web tools switched off, as in this Python SDK call:

```python
import anthropic

client = anthropic.Anthropic()
lesson_writer = client.beta.agents.create(
    name="lesson_writer",
    model={"id": "claude-sonnet-5-5"},
    system="You write middle school lesson plans.",
    tools=[{"type": "agent_toolset_20260401",
            "configs": [{"name": "web_search", "enabled": False},
                        {"name": "web_fetch", "enabled": False}]}],
    betas=["managed-agents-2026-04-01"],
)
```